Sometimes a self-hosted Claude Managed Agents server on the Docker Compose stack for development answers `not_ready` because of its database, yet the server log mentions no refused login and no broken connection. The remaining question is reachability: can the server get to the database at all? Verify that next. This step comes after you have read the output of `docker compose logs -f cma-server` and found neither of the two usual causes, and it applies when the readiness check in the `failed` state is the one named `database`.